**Setting provisioning mode to "Invite only" during an IdP switch**

"Invite only" is the provisioning mode that an administrator selects, if applicable, as the second step of switching a Claude or Claude Console organization's identity provider (IdP). It is set approximately one hour after SCIM user-sync pushes from the current IdP are disabled. The setting is under Global SSO Configuration on the "Identity and access" page: claude.ai/admin-settings/organization for Claude, platform.claude.com/settings/identity for Console. The change must be made on all connected Claude or Console organizations.